**Messaging between Claude Code sessions on one machine with a cloud provider or telemetry off**

Two Claude Code sessions on the same machine could exchange messages on Bedrock, Vertex or Foundry starting with version 2.1.248, published August 27, 2026. The same release enabled this when telemetry was turned off. The capability is called cross-session messaging, and it works through the `ListAgents` and `SendMessage` tools.